**A teammate says "progress updates" are something Claude writes. I've been sending them myself for async tools. Who's right?**

Both of you, because the Claude Platform documentation uses the term in two senses.

For async tools, a progress update comes from your application. It's a late result for a call with `"status": "running"`, sent to give Claude output while the work continues.

Where the documentation covers the models and `thinking.display` settings for text that Claude writes before a tool call, a progress update is Claude's own note, not a result that you send. On some models that text can come back as a `thinking` block, which is empty at those models' default `thinking.display`. Check who the author is, your app or Claude, to tell which meaning applies.